A community theater's PHP website needs an assistant that can check costume stock. The stock lives behind a Model Context Protocol (MCP) server on the same machine, and the volunteer webmaster would rather not write conversion code between that server and Claude.

The Anthropic PHP SDK offers client-side MCP helpers that rely on the official MCP PHP SDK, the `mcp/sdk` package. One Composer command pulls in what is needed:

```bash
composer require "anthropic-ai/sdk" "guzzlehttp/guzzle:^7" "mcp/sdk"
```

With an MCP client in `$mcp`, `BetaMcp::tools($tools, $mcp)` converts the stock tools for `$client->beta->messages->toolRunner()`, which runs tool calls automatically. `BetaMcp::message($message)` converts a single MCP prompt message to Claude API format. For a resource such as a costume sizing chart, `BetaMcp::resourceToContent($resource)` yields a content block, while `BetaMcp::resourceToFile($resource)` yields a file object for upload.